**One of my Claude Code sessions is listed as `mac-quiet-otter`. I never typed that! I expected something based on my folder name. Where did it come from?**

It comes from Remote Control. In Claude Code v2.1.349 or later, when Remote Control is on, a session that has no title is listed under the same name that claude.ai and the Claude app display for it, and `mac-quiet-otter` is an example of such a name. Both conditions matter: the version must be v2.1.349 or later, and Remote Control must be on.

The folder-based label you had in mind is the default display name, which joins the working directory's name to a two-character suffix, as in `my-app-3f`. To choose your own name, run `/rename auth-refactor` during the session.